**Allow local MCP servers**

**Allow local MCP servers** is a switch on the Enterprise Admin Console's **Connectors** page under **Desktop 3P**. When it's off, Claude Code 2.1.335 or later doesn't start the local (stdio) MCP servers that developers, projects, and plugins add, including plugins from the organization's **Plugin marketplaces**. Servers reached at a URL, even a `localhost` address, aren't covered. A local server from the developer's or project's settings that is already running stays up until the session ends. An administrator can make an exception through an `allowedMcpServers` list in the JSON on the **Claude Code** page.